**`client.Beta.Bedrock.Sessions.Threads`**

`client.Beta.Bedrock.Sessions.Threads` is a beta resource of the Anthropic Go SDK with three methods, and it has no `New`, `Update` or `Delete`. `Get` calls GET /v1/sessions/{session_id}/threads/{thread_id}, `List` calls GET /v1/sessions/{session_id}/threads, and `Archive` calls POST /v1/sessions/{session_id}/threads/{thread_id}/archive. `Get` and `Archive` take `threadID` as their only positional ID and return `*anthropic.BetaManagedAgentsBedrockSessionThread`. `List` takes `sessionID` and returns a `*pagination.PageCursor` of that thread type.

```go
client.Beta.Bedrock.Sessions.Threads.Get(ctx context.Context, threadID string, params anthropic.BetaBedrockSessionThreadGetParams) (*anthropic.BetaManagedAgentsBedrockSessionThread, error)
client.Beta.Bedrock.Sessions.Threads.List(ctx context.Context, sessionID string, params anthropic.BetaBedrockSessionThreadListParams) (*pagination.PageCursor[anthropic.BetaManagedAgentsBedrockSessionThread], error)
client.Beta.Bedrock.Sessions.Threads.Archive(ctx context.Context, threadID string, params anthropic.BetaBedrockSessionThreadArchiveParams) (*anthropic.BetaManagedAgentsBedrockSessionThread, error)
```